Asking about tags in groups keeps the income and expense discussion efficient when ERP rules are planned for a crypto organization on Tres Finance. One question can cover whether every deposit tag maps to its product liability account, and another whether the clearing tags SWAP, BRIDGE and INTERNAL TRANSFER should all go to Swap Clearing. Tags that have no obvious matching account are raised for clarification. Claude is told to work this way by Step 4b, "Income/Expense Strategy", of the `tres-erp-rule-suggestions` skill, which ships in the TRES Finance plugin for Claude Code.